**Q: My interviews point one way and my survey points another. I figured Anthropic's synthesize-research skill would treat that as a sign that one of them is broken. Is that so?**

That isn't how it reads the situation. According to the synthesize-research skill in Anthropic's product-management plugin, disagreement between sources is interesting, because it may reveal different user segments or contexts. The point appears in the skill's guidance on triangulation, which means combining multiple data sources to strengthen findings. The same guidance says that a finding supported by multiple sources and methods is much stronger than one that rests on a single source. So agreement across your interviews and survey would strengthen a finding, while a mismatch may mean that different segments or contexts are involved.